**I always install the newest `anthropic` package. Is that fine for trying compaction with Claude Opus 4.6 on Amazon Bedrock?**

Not for this model. The latest SDK defaults to API version `2026-10-21`, which models numbered 4.6 or lower don't support on Bedrock, so requests can return a 400 error. Install the last major version before that change and pin it:

```bash
pip install -U "anthropic[bedrock]<2"
```

Compaction on demand summarizes the conversation in `messages`. Its beta name is `compact-2026-09-04`, paired with `compaction={"type": "summarize"}`:

```python
from anthropic import AnthropicBedrock

client = AnthropicBedrock(aws_region="us-west-2")

response = client.beta.messages.create(
    model="global.anthropic.claude-opus-4-6-v1",
    max_tokens=16000,
    betas=["compact-2026-09-04"],
    messages=[
        {"role": "user", "content": "Name the main entities for a recipe app."},
        {"role": "assistant", "content": "Recipe, Ingredient, and Step."},
        {"role": "user", "content": "Now suggest field names for Recipe."},
    ],
    compaction={"type": "summarize"},
)
print(f"Stop reason: {response.stop_reason}")
```